Data residency in the Claude Managed Agents beta is addressed by fixing the geography in which model inference takes place. You can make that choice once on the agent, so that sessions started from it use the setting, and you can override it per session when one run should differ. The field that carries the choice is `model.inference_geo`.